Delegation, Description, Discernment and Diligence are the four skills named in Claude Academy's AI Fluency for Small Businesses course. Description and Discernment make up a tight loop in which the user describes a request, judges the model's response and describes again. Delegation sets the stage for that loop, and Diligence closes it. Taken as a pair, Delegation and Diligence form the outer loop.